A Ruby application that wants a `Planet` object from Claude Opus 5.6 hands the class itself to the request. The Claude Ruby SDK supports this through structured outputs, a stable feature in which the response follows a JSON schema. The class has to inherit from `Anthropic::BaseModel`.

```ruby
class Planet < Anthropic::BaseModel
  required :name, String
end

message = client.messages.create(
  model: Anthropic::Model::CLAUDE_OPUS_5_6,
  max_tokens: 1024,
  messages: [{ role: "user", content: "name the largest planet" }],
  output_config: { format: Planet }
)

planet = message.parsed_output
```

The class goes in through `output_config: { format: Planet }`, and the typed instance is read from `parsed_output`.